Searching artifacts from chat, Code, and Cowork together became possible in Claude Desktop on 2026-06-16, with a "Filter by" control to narrow results by source and a "New artifact" menu. This was the unified Artifacts view of v1.13576.0. Inside a Code session, the title dropdown moved between the session's published artifacts, a last-updated time was shown, a share link could be copied, and the overflow menu offered open, share, and delete. Those controls belonged to the in-session artifact panel, updated in the same version.